**Version history, Current, and Compare with current**

**Version history** is an option in the menu at the end of an item's row on the **Inventory** tab or **Plugins** page of Claude **Organization settings**, on Team and Enterprise plans. Selecting it goes straight from the table to the versions of an organization plugin or skill. In that list, **Current** marks the version that members get now. Each version has its own menu, where **Compare with current** shows what changed.